To show another person that a course was finished, a learner can send a link that the recipient is able to verify. On Claude Academy, such a link is available from the learner's own account, where the credential can also be viewed. It appears there only after the final quiz has been passed, and it is the completion badge for AI Fluency for educators.